# Zoom native SDK logging compared: iOS, Android and desktop

Each native Zoom SDK switches logging on through its initialization parameters, but the names differ by platform. The comparison below follows the "SDK Logs & Troubleshooting" reference in the Zoom plugin from Anthropic's knowledge-work-plugins repository.

iOS (Swift):

```swift
let initParams = MobileRTCSDKInitParams()
initParams.enableLog = true
initParams.logFilePrefix = "zoom_sdk"
```

Android (Kotlin):

```kotlin
val initParams = ZoomSDKInitParams().apply {
    enableLog = true
    logSize = 5 // MB
}
```

Windows, macOS and Linux (C++):

```cpp
initParam.enableLogByDefault = true;
initParam.logFilePrefix = L"zoom_sdk";
```

The two mobile SDKs share the flag name `enableLog`, while the desktop SDKs use `enableLogByDefault`. The iOS and desktop examples both set `logFilePrefix` to `zoom_sdk`. The Android example sets a `logSize` instead, measured in MB.

Once logging is on, the files go to a default location that also depends on the platform:

| Platform | Switch | Default log location |
|---|---|---|
| iOS | `enableLog` | App's Documents directory |
| Android | `enableLog` | App's files directory |
| Windows | `enableLogByDefault` | `%APPDATA%\ZoomSDK\` |
| macOS | `enableLogByDefault` | `~/Library/Logs/ZoomSDK/` |
| Linux | `enableLogByDefault` | Working directory |

The three desktop systems therefore share one snippet but write to three different places.

For iOS, the reference also shows how to ask the SDK for its log path in code, as part of native crash debugging. `setEnableCrashReport(true)` turns on crash reporting, and `getLogPath()` returns where the logs are:

```swift
MobileRTC.shared().setEnableCrashReport(true)

let logPath = MobileRTC.shared().getLogPath()
print("Logs at: \(logPath)")
```